**One run of the Security posture daily check**

A run of this Compliance API check begins only once the day's re-read of the Activity Feed has finished, so that late activities are already in your store. It then proceeds as follows:

1. Call List organizations and collect each linked organization's `uuid`.
2. Call the Security posture endpoint one time per organization.
3. Apply the set-aside rules to remove what cannot be compared.
4. Per security control, keep the stored attestation activity with the latest `created_at`, if any.
5. Look up the control in the decision table: Match, Expected, or Look into.